**Q: We run several Claude models in production. Claude Opus 5.5 is marked legacy, which I take to mean it's already shut off. How do I check this for all our models without hunting down each announcement?**

Legacy does not mean shut off here. Claude Opus 5.5 has the status Active (legacy): it is still available, and its retirement is set for no sooner than September 22, 2027. Anthropic suggests that you consider migrating to Claude Opus 5.6.

To check the rest of your models, open the Claude Platform "Model deprecations" page. It gives the lifecycle status and the retirement commitments for every Claude model in one place:

https://platform.claude.com/docs/en/about-claude/model-deprecations

Compare the models you have deployed against that list when you plan migrations.